A Claude Pro, Max, or Ultra subscription can be cancelled at any time. The steps depend on the platform where the subscriber originally signed up. A plan bought on the web version of Claude (claude.ai) or in Claude Desktop is cancelled through Settings > Billing. A plan bought in Claude for iOS or Claude for Android is cancelled by following the instructions for that mobile platform. Cancelling at least 24 hours before the next billing date avoids a charge for the next period.